**Q: Was the rebroadcast of "Claude in Microsoft Foundry: Tool Integrations in Practice" a new live presentation?**

No. That listing of the webinar was a pre-recorded event, a rebroadcast of the session held on 3 September. The live part was the chat, where Anthropic team members were to answer attendees' questions while the recording played. The presentation itself was the 3 September session, which features Amanda Wong of Anthropic and Haoran Cheng of Microsoft and covers the tool integrations available for Claude in Microsoft Foundry hosted on Azure.